Launch v0 is the third step of Anthropic's launch-your-agent skill for Claude Code, and it puts the first version of the founder's agent on Claude Managed Agents. The order is fixed: environment → agent → session → outcome kickoff, with the kickoff run on eval case 1, the first of the founder's test cases. Claude then watches the stream and hands the founder the Console link for the workspace of the API key in use.